A new hire at a fintech startup tries to sign in to the company's organization from Claude Code in his terminal, and the sign-in is refused. The laptop still has managed settings from an earlier setup that forced logins through a gateway.

For an organization managed through the Enterprise Admin Console, two login settings on the computer can block the sign-in. Claude Code refuses it if the managed settings contain `forceLoginGatewayUrl`, or if they set `forceLoginMethod` to `console` or `gateway`. The value `console` is blocked too, even though the organization is run from an admin console.

The administrator who maintains the laptop's managed settings removes `forceLoginGatewayUrl` and makes sure `forceLoginMethod` holds neither of those two values. With both conflicts cleared, these settings no longer stand in the way of the sign-in to the organization.